The Google Ads search term audit is a Claude Cowork workflow shown in Anthropic's on-demand webinar "How Anthropic's marketing team uses Claude Cowork". It mines a Google Ads account and flags negatives, meaning terms to exclude from ad matching, and it gives reasoning for what it flags. The workflow waits for the user's approval before changing anything. Austin Lau, from growth marketing at Anthropic, demos it as one of the workflows he runs every week.